**Our product manager wants a business case. Why would we bother letting people sign in to our Claude connector with their Claude account?**

The main gain is that signing up for your application and connecting your MCP connector become one flow that ends back in Claude. That helps in four ways:

- **User acquisition:** Claude users become your users by signing up from inside Claude.
- **Less drop-off at sign-up:** new users use their Claude account and don't create a separate login.
- **Reach:** people find and add connectors inside Claude, such as from the directory or a suggestion in a chat.
- **One login:** the same option also works in your app or website.

The feature is in beta and is for remote connectors with a Verified listing in the Connectors Directory.